On his first day, a new paralegal signs in to Claude and finds only a settings page, with nothing to chat with. A colleague can chat but sees web search greyed out. Both have the "Custom" role in a Claude Enterprise organization, and what they see points to the cause.

A restricted capability, meaning a built-in feature such as web search, appears greyed out or hidden with one of two messages:

- "This feature is disabled for your organization." means it is off at the organization level. No custom role can grant it until an Owner or Primary Owner turns it on.
- "Contact your admin to request access to this feature." means the member's roles don't grant it.

The paralegal's case is the third possibility. A member whose roles grant no product access lands on their settings page at sign-in with no products available. He needs a custom role, assigned through a group, that grants one.